**Working with one RBAC group by its ID**

A single role-based access control (RBAC) group is identified by `{rbac_group_id}` in the path `/v1/organizations/rbac_groups/{rbac_group_id}`. Deleting the group is a `DELETE` whose result type is `DeletedRbacGroup`. Modifying it is a `POST` and reading it is a `GET`, and both of those produce an `RbacGroup`. The matching Anthropic Rust SDK methods are `delete(RbacGroupDeleteParams)`, `update(RbacGroupUpdateParams)` and `retrieve(RbacGroupRetrieveParams)`, called on `client.organization().rbac_groups()` and awaited.

```rust
// params: RbacGroupDeleteParams -> DeletedRbacGroup
client.organization().rbac_groups().delete(params).await;
```